A children's product, a novel AI feature, or anything under a regulator's active attention may deserve more scrutiny than finishing a privacy impact assessment (PIA) and shipping. Anthropic's Product Counsel plugin (`product-legal`) reserves a dedicated skill for the 10% where "PIA done, shipped" falls short, and that skill says plainly that most launches need no such treatment. Where the launch review goes broad across a launch, this one goes deep on a single issue. Its name in the `claude-for-legal` repository is feature-risk-assessment.